**Q: People keep saying "the orchestrator runs the tool" when they describe keeping secrets out of a Managed Agents container. Beginner question: is the orchestrator a separate service I have to set up?**

It's your own client process, the one reading the Claude Managed Agents session's SSE stream. Its job has three steps. It receives an allowed `agent.custom_tool_use` event, makes the call with its own credentials, and sends the output back as a `user.custom_tool_result` event through `client.beta.sessions.events.send()`. In TypeScript, the last step looks like this, where `result` is the call's output:

```ts
await client.beta.sessions.events.send(session.id, {
  events: [{
    type: 'user.custom_tool_result',
    custom_tool_use_id: event.id,
    content: [{ type: 'text', text: JSON.stringify(result) }],
  }],
})
```

Because the call happens in that process, the key never reaches the container.